**Our team holds Specialized Access in Anthropic's Cyber Verification Program. Everyone already knows what to do if something goes wrong. Do we really need to write it down?**

Yes. At the Specialized Access level of the Cyber Verification Program (CVP), the Customer, meaning your organization, must maintain a documented incident procedure. An unwritten understanding among staff doesn't meet the requirement. The procedure applies to suspected compromise or misuse of the grant, so it has to be usable before anything is confirmed, and it must cover credential revocation, seat suspension, and notifying Anthropic.

One exception exists for government entities: a FISMA Authority to Operate with an annual independent Inspector General assessment against NIST SP 800-53, or an equivalent national scheme, satisfies the Incident Procedure requirement.